**Q: Hi all! I keep clicking through admin screens to check which settings apply in each of our Claude organizations. Any chance that's available in code?**

It is. For Claude Enterprise organizations, the Compliance API can read each organization's effective settings, meaning the settings in force for it.

The same area of the API lets you enumerate four things: linked organizations, members, roles, and directory groups. A Claude Enterprise tenant has one parent organization, with claude.ai organizations and Claude Console organizations linked beneath it. When your key covers the parent, the directory endpoints return data from every linked organization of either kind.

These calls need a Compliance Access Key carrying the relevant scope, passed in the `x-api-key` header, plus the `anthropic-version` header on each request.